**Q: I'm new to this and am setting up a small pilot. If I configure a Bedrock bearer token, will my teammates have to log in to anything?**

They won't. With bearer token authentication (`inferenceBedrockBearerToken`) in Claude Desktop on 3P with Amazon Bedrock, the app shows a welcome screen at first launch, and the user clicks its button to continue. Users never re-authenticate until you rotate the key in the managed profile.

The token is a long-lived secret distributed in that profile. Because the key is shared, CloudTrail has no per-user identity. It's the simplest way to start and suits a proof of concept for a single team, but it isn't recommended for broad rollout.